Every time the connection drops, a solar installer's proposal agent stops getting answers from the company's roof-measurement function, even though the SDK piece executing it is able to reconnect.

The explanation lies in how the Claude Managed Agents tool runner pattern joins two tasks in TypeScript. `runner` comes from `client.beta.sessions.events.toolRunner`:

```typescript
async function runTools() {
  for await (const call of runner) if (call.isError) console.error(`${call.name} failed`);
}
const stop = new AbortController();
try {
  await Promise.all([runTools(), followSession(stop.signal).finally(() => runner.abort())]);
} finally {
  stop.abort();
}
```

`runTools()` iterates the runner and logs the name of any failed call. `followSession` is the developer's own function, which sends the `user.message` and follows the event stream. When it returns, `.finally` aborts the runner. The installer's version returned at the first dropped stream. It must reconnect until the turn is over, meaning it reads `session.status_terminated`, or `session.status_idle` with a stop reason other than `requires_action`.